**Q: If Claude saves a file during a computer use session, do I download it from Anthropic afterward?**

There's nothing to fetch, because the file is already on your side. The computer use tool is a client-side tool: your application performs the actions, so screenshots and files are captured and stored in your own environment, not by Anthropic. Look for the file on the virtual machine or container where you ran Claude's calls.

On data retention, the tool is eligible for ZDR (zero data retention). That eligibility comes with a condition, which is that restrictions apply to Covered Models. Check whether the model you use falls in that group before assuming the eligibility holds without limits.